**Q: When switching to `client.messages.create()` in the `anthropic` Python SDK, can't I drop my whole old completions transcript, preamble and all, into a single `user` message?**

Split it along its existing structure instead. A Text Completions prompt marks turns with `HUMAN_PROMPT` and `AI_PROMPT`, and each part has its own place in a Messages request. Instructions written before the first `HUMAN_PROMPT` go into the `system=` parameter. The alternating sections after that become alternating entries in `messages`, with role `user` for each `HUMAN_PROMPT` section and role `assistant` for each `AI_PROMPT` section.

```python
message = client.messages.create(
    model="claude-opus-5-6",
    max_tokens=256,
    system="You are a geography tutor.",
    messages=[
        {"role": "user", "content": "Name a long river."},
        {"role": "assistant", "content": "The Nile."},
        {"role": "user", "content": "Where does it end?"},
    ],
)
```

Both constants are removed in 1.x, so the old string builder has to go regardless.